An interface that shows both the agent's prose and its tool activity in Claude Managed Agents (beta) can stream only the prose incrementally. No partial version of a tool use, a tool result or an MCP result is ever sent as a preview, so the display should not wait for one. Incremental previews are reserved for assistant text, and the feature that supplies them, through the `event_deltas[]` stream parameter, is called event deltas.